A paralegal uploaded his own plugin to Claude on his firm's Team plan. When he tries to give it to a coworker, the dialog offers no way to add her and displays the message "Direct sharing is turned off for your organization".

That message in a Claude plugin's share dialog means sharing between members is switched off, either for the whole organization or for his role. He can't fix it from his own account. An Owner has to turn sharing on, so his next step is to ask one and point them to the guide "Let members share plugins with each other". In the meantime **Share** still opens, and he can use it to remove people who already have access, but he can't add anyone until an Owner makes the change.